**Design note: a support and engineering pipeline on Claude Managed Agents**

This system runs four kinds of Claude Managed Agents sessions (beta). For each we chose between a plain `user.message` and an *outcome*, started by a `user.define_outcome` event. With an outcome we declare what "done" means in a rubric, and the harness iterates, grades and revises until the artifact meets the rubric, `max_iterations` is reached, or the run is interrupted.

**Support desk agent: `user.message`.** It answers one customer question after another. Wrong answers are costly, and we considered an outcome per answer, a checker agent, or a client loop that re-checks replies. All three were dropped, because agents that serve a stream of questions use plain messages regardless of how much accuracy matters.

**Issue fixer: outcome.** Issues also arrive as a stream, but each one turns into a pull request. A request that becomes a deliverable of its own gets an outcome in its session. A short reply to a question would not qualify. Each PR iteration is scored by a separate grader running in an independent context window, and the agent receives the gaps for each criterion.

**Nightly ticket cleanup: `user.message`.** This scheduled run files, escalates and closes tickets. Its work consists of changing records in an outside system, with no artifact to grade.

**Weekly summary: outcome.** This run compiles a report and emails it. Sending the report does not change its nature as an artifact. If we later have the same run close stale tickets, it will still use an outcome, since the artifact decides when a session does both.